**`alwaysThinkingEnabled: false` on third-party providers**

`alwaysThinkingEnabled` set to `false` is how Claude Code users turn extended thinking off for every session, but the result differs on third-party providers. There, Claude Code omits the `thinking` parameter instead of turning thinking off. Adaptive-reasoning models may therefore still think.

```json
{
  "alwaysThinkingEnabled": false
}
```

On any provider, the value has no effect on models that always think, such as Opus 5.5, Sonnet 5.5, Haiku 5.5 and the Fable models.